**Q: Our team is writing an internal setup guide for Zoom's React Native Meeting SDK, based on the demo docs. I suspect those steps change between versions and that we should label the guide with the version it covers. Is that so?**

Yes. The Zoom plugin for Claude, in anthropics/knowledge-work-plugins, flags a version and toolchain caveat in the demo docs. According to its notes, the demo docs include version-conditional setup, meaning steps that apply only to certain versions. One example is artifact handling for versions before `6.4.5`. The demo docs also carry a non-Expo limitation.

The plugin's notes recommend keeping integration guides version-scoped to avoid false assumptions during upgrades, so state the SDK version in your guide and note the non-Expo limitation.